**Fixing the `users:read` error in Claude Tag**

The `users:read` error appears when Claude Tag cannot check a Slack channel for guests because the Claude app lacks that permission. A Slack workspace admin resolves it by re-approving the app from Claude for Slack (claude.com/claude-for-slack). The app should not be uninstalled first, since re-approval installs over it. To verify, mention Claude in the affected channel: a reply in place of the permission message shows that the fix worked.